Two tasks face a life sciences organization planning AI adoption: finding high-impact use cases in R&D, clinical development, regulatory affairs, and commercial functions, and building business cases that earn cross-functional support while still meeting compliance requirements. Both topics are covered, in that order, by Anthropic's Enterprise AI Transformation Guide for Life Sciences.